**The `anthropic` requirement line when a project adopts Python SDK 1.x**

In a dependency manifest such as `pyproject.toml`, `requirements.txt` or `Pipfile`, the `anthropic` requirement decides which release of Anthropic's Python SDK for the Claude API gets installed. An upgrade from 0.x moves that requirement to 1.x and keeps the pin style the project already uses. The lockfile (`uv.lock` or `poetry.lock`, for example) is then regenerated. Because 1.x needs Python 3.10 or later, the project's Python floor and CI matrix rise as well. Before writing the pin, confirm that a 1.x release is published:

```bash
pip index versions anthropic
```